A freelance developer experimenting with Anthropic's "Ship Your First Managed Agent" workshop asks why the place where the agent saves its report should matter, since the file exists either way. The workshop's `postmortem-report` skill, which instructs the agent on building a postmortem PDF in its sandbox, gives a fixed destination:

```
/mnt/session/outputs/postmortem.pdf
```

The reason is stated directly: "Only files under `/mnt/session/outputs/` reach the user." A PDF written anywhere else in the sandbox would not get to the developer, however complete it was. If a finished report fails to appear, the save path is one thing to compare with this instruction. File output of the postmortem PDF is what Part 4 of the workshop, built on Claude Managed Agents, adds.